A two-person team is building a contract-summarizing tool. Everything they run is paid for through one AWS account, with permissions handled by IAM roles. They want Claude to read documents, run code on extracted tables and try beta capabilities, while keeping access and billing with AWS.

Claude Platform on AWS fits this setup. It makes the full Anthropic platform reachable through an AWS account, including the Messages API, Agent Skills, code execution and beta features. Anthropic operates the service. AWS supplies three things around it: the authentication layer (SigV4 request signing or an API key), access control based on IAM, and billing integration through AWS Marketplace. The team can govern who calls Claude with IAM and be billed through AWS Marketplace, while the models run on Anthropic-managed infrastructure.